**Customer use** is a Verification Portal setting required on the organization that creates user profiles and enrollment links when a Claude Platform vendor's customers ("end customers") apply to Anthropic for zero data retention (ZDR). That organization must also be on the Claude API and be without HIPAA readiness. It's usually the organization that serves end customers, and a vendor that has no such organization asks its account team.